**How to review what a Claude Code loop is using**

Claude Code has three commands for checking the usage of a loop, meaning an agent that repeats cycles of work until a stop condition is met. Delba de Oliveira and Michael Segner list them under the advice to review usage in their June 30, 2026 article "Loop engineering: Getting started with loops."

**1. See where recent usage went.**

```
/usage
```

This command breaks down recent usage by skills, subagents, and MCPs.

**2. Check progress on a goal.**

```
/goal
```

Given a condition, `/goal` defines what done looks like so that Claude keeps iterating. Entered with no arguments, as shown here, it reports the number of turns and the token usage so far.

**3. Inspect individual agents.**

```
/workflows
```

The `/workflows` command shows each agent's token usage. An agent can be stopped at any time.

The three views answer different questions. A breakdown across skills, subagents, and MCPs comes from `/usage`. A running count of turns and tokens comes from bare `/goal`. A per-agent figure comes from `/workflows`.

**4. Reconsider the model and effort level.**

The authors state that "your model and effort level choices are among the biggest levers on what a loop costs." For proactive loops, which an event or schedule triggers with no human in real time, they suggest routing routines to smaller, faster models and using the most capable model for judgment calls.